**I keep asking Claude Code for workflows one task at a time. Can it just decide on its own, and will that choice stick after I restart?**

Ultracode does this. It is a Claude Code setting that turns on automatic orchestration of dynamic workflows (scripts that coordinate many subagents), so Claude plans one for each substantive task without waiting for a request. It works at whichever effort level the session runs at. Turn it on at the prompt:

```text
/effort ultracode
```

That command lasts for the current session only. To have every session begin with ultracode on, set the `ultracode` setting. Switch it off with `/effort ultracode off`. On versions before v2.1.284, `/effort ultracode` set the session to `xhigh` and the off command failed.